**Q: How do I see what we spend on Claude Code versus chat versus the Slack integration?**

Group by product on Anthropic's beta Get Cost By Dimension endpoint (`GET /v1/organizations/analytics/cost`) with `group_by[]=product`. Each row's `group.product` names the product surface that produced the cost. Values include `chat`, `claude_code`, `cowork`, `office_agent`, `claude_in_chrome`, `claude_design`, `claude_tag`, `chat_cowork_unified`, `claude_meetings`, `science` and `cc_security_autopatch`.

The Slack one is `claude_tag`, meaning Claude Tag, the Claude product in Slack. `cc_security_autopatch` is work that Claude Security runs for the organization.

The field is null unless product is in `group_by[]`. In grouped results it can still be null when usage can't be attributed to a known surface, and some unattributed usage is reported as "other", so handle both.